**Q: For Zoom Video SDK recordings going to our S3 bucket, my understanding is that an access key is easier but role assumption is the safer route. Is that accurate?**

Yes, that matches how the Video SDK skill in the partner-built Zoom plugin (anthropics/knowledge-work-plugins) describes it. BYOS, or Bring Your Own Storage, is the Video SDK feature that has Zoom save cloud recordings directly to your Amazon S3 bucket, and it offers two authentication options. The first is an AWS Access Key, which has the simpler setup. The second is Cross Account Access, which works through IAM role assumption and is the more secure of the two.